"Substitution" names the only way that cheap-model tokens cut spending in a Claude-powered app: the cheap model performs the work in place of the strong one. Its opposite, "addition", keeps the strong lead model on the job and runs a cheap helper beside it, and that arrangement never pays. The reason is the price of consuming the help, since a strong lead spends roughly an order of magnitude in its own tokens to take it in. The finding reflects representative benchmark evals and should be re-measured on the app's eval.